**Stopping permanent tool approvals in coding sessions**

A platform engineer doesn't want developers to approve a connected tool once and never be asked again, whether they code on the laptop, in WSL, or on a remote server.

On a third-party (3P) deployment of Claude Desktop, the key to set is `mcpPersistentAlwaysAllowEnabled`. Claude Desktop v2.42304.0 (2026-10-15) changed it to also apply to Code sessions on the device, in WSL and over SSH. With the value `false`:

- Prompts for MCP (Model Context Protocol) tools offer "Allow for this session" instead of "Always allow".
- Scheduled tasks offer no lasting approval unless `mcpScheduledTaskApprovalLifetimeDays` is one day or more.

If the team has scheduled tasks that need an approval to last, she keeps the first key at `false` and sets `mcpScheduledTaskApprovalLifetimeDays` to one day or more.